# Claude Code Bash sandboxing: choosing your next step

Bash sandboxing confines the shell commands that Claude runs through its Bash, PowerShell, and Monitor tools. It stays off until you enable it. Find your situation below.

**You are on macOS and want to start.** Enter `/sandbox` in Claude Code and select a sandbox mode.

**You are on Linux or WSL2 and want to start.** Install two packages before anything else, then enter `/sandbox` and select a mode. "Set up Bash sandboxing" in the Claude Code docs covers both the installation and the command.

**You are on Windows.** Run Claude Code in WSL2, then follow the WSL2 path, including the two packages.

**The sandbox is on, but your project needs more access.** A build might write outside the folder where you started Claude Code, or an install might connect to a package registry you haven't allowed. You can allow the folders, websites, and programs that the work calls for, and the setup page explains how after the enabling steps.

**A command started failing.** Search for its error message in "Troubleshoot Bash sandboxing".

**You need the AppArmor profile for Ubuntu.** The troubleshooting page has that too.

**You want to know the default access, or what each permission mode does.** The "Bash sandboxing reference" covers both.

**You need a security boundary.** Bash sandboxing isn't one, because anyone who can choose the commands Claude runs can get around it, for instance by having Claude rerun a command outside the sandbox. Running Claude Code in a container or virtual machine limits what Claude Code itself can reach.